# Two resource families and their scopes in the Anthropic Terraform provider

On the Claude API, many resources in the Anthropic Terraform provider belong to one of two families, and each family expects a different scope.

## Managed Agents resources

Agents, environments, vaults, vault credentials, skills, memory stores, memories, and deployments make up the first family. Their types include `anthropic_beta_agent`, `anthropic_skill`, and `anthropic_beta_deployment`, and those with `beta_` in the name call beta APIs. They set up Claude Managed Agents in the workspace that the provider acts in. Each is created once and lasts across sessions.

Three kinds of credential in the comparison below work for them. A federation profile works if its rule has `workspace:developer`, and no other scope does. A login works with its default scopes, which `--scope org:admin` replaces. A workspace-scoped Developer API key also works.

## Organization resources

The second family calls the Admin API and splits into two groups.

- **Group 1:** workspaces, workspace members, external keys, OpenTelemetry destinations, and organization user data sources.
- **Group 2:** service accounts, workspace service accounts, federation issuers, federation rules, and federation rule workspaces.

| Credential | Managed Agents | Group 1 | Group 2 |
| --- | --- | --- | --- |
| Federation profile | Rule with `workspace:developer` | Rule with `org:admin` | Rule with `org:admin` |
| Login | Default scopes | `--scope org:admin` | `--scope org:admin` |
| Workspace-scoped Developer API key | Yes | No | No |
| Admin API key | No | Yes, with a limit | No |

The limit on the Admin API key is that changing workspace members, external keys, or OpenTelemetry destinations calls for an `org:admin` token.

## Where `org:admin` ends

Even an `org:admin` token doesn't cover every organization change. Some changes have to be made in the Claude Console, and managing a federation rule that grants `org:admin` is one of them.